**Forum thread: "We run no Kubernetes. Can our ECS tasks still federate to the Claude API?"**

**Question.** We have three ECS tasks, each with its own IAM role. Can they use Workload Identity Federation for the Claude API, and what do we need?

**Accepted answer.** Yes. ECS tasks, like Lambda functions and EC2 instances, use the AWS STS `GetWebIdentityToken` path. The Kubernetes projected-token alternative functions only in a pod. It is an option for EKS, where it has fewer setup steps, although STS is the recommended path there too.

Your attached IAM roles cover the first prerequisite. Each task also needs the `aws` CLI or an AWS SDK, and someone on your team needs Claude Console permission to create service accounts, federation issuers and federation rules for your Anthropic organization.

Turn on outbound web identity federation for the AWS account, then attach this policy to each task's role:

```json
{"Version": "2012-10-17", "Statement": [{"Effect": "Allow", "Action": ["sts:GetWebIdentityToken"], "Resource": "*"}]}
```

On the Anthropic side you create an issuer, a service account and a federation rule, which maps AWS tokens to the service account. Use the Admin API, or go to `platform.claude.com/keys/workload-identity` in the Claude Console, click **Connect workload** and select **AWS**. The values are identical either way.

**Follow-up.** Can one rule cover all three roles?

**Reply.** A `subject_prefix` like `arn:aws:iam::123456789012:role/*` maps multiple roles to a single service account. Use it only if you intend that sharing. Otherwise match the exact role ARN and keep each rule as specific as the workload allows.